Once a status note has been displayed, it may seem safe to drop it from the conversation history, but it should stay. The visible text is a summary, and the block gives a model such as Claude Opus 5.6 its full note on the next request. So when an app sends a `tool_result` through the Claude Messages API, the assistant message before it contains the entire previous response, with every thinking block. The rule covers progress updates, the notes between tool calls whose display setting (`thinking.display: "updates"`) is in beta.